**Our report generator only runs Monday mornings. Which flag keeps the schema cached between runs?**

*Claude Opus 4.6, structured outputs, same schema each week.*

You don't switch this cache on. On Claude 5.5 and earlier models, including Claude Opus 4.6, the API caches the grammar that it compiles from your schema automatically. The lifetime is 24 hours, and the clock starts at the grammar's most recent use, not at its original compilation.

For a weekly job, a seven-day gap is well past that window, so the first request each Monday pays the compilation latency again, and the rest of the batch is much faster. A schema that gets used at least once within every 24 hours keeps extending its time in the cache.